A new associate has access to only two of his firm's Consilio engagements. Before searching Consilio data from within Claude, he wants to know whether results will include material from matters he cannot open in the browser.

According to the Claude marketplace listing for Aurora, the read-only connector that brings Consilio data to Claude, they will not. The listing states: "Every response is scoped to what you're already entitled to see on the Consilio web products." His existing Consilio entitlements therefore set the boundary for what Aurora returns. When he asks Claude to find a matter, list workspaces or search documents through Aurora, the listing's claim is that each response stays within what he may already view on Consilio's web products. A colleague with different entitlements would get responses scoped to her own access instead.